**A script that suddenly reads `[REDACTED]`**

Owen wrote a helper that asks Claude Code for the details of a configured MCP server, pulls the access token out of the printed text, and reuses it to test the server. MCP servers are the external tool providers that Claude Code connects to. After an update, every test failed to authenticate, and the token variable held the word `[REDACTED]`.

This is intended. Claude Code 2.1.346, released December 11, 2026, changed `claude mcp get` to hide secret header and environment values, such as `Authorization` tokens. Scripts that read those values from the command's output now get `[REDACTED]` in their place.

On 2.1.346 or later, `claude mcp get` is therefore no longer a way to obtain a secret. Owen needs to change his helper so that it takes the token from wherever he originally stored it.